**Questions and answers: rate limits for fast mode on the Claude API**

*Which requests are fast mode requests?*
Those sent with `speed: "fast"`. Fast mode is in research preview for Claude Opus 5, and it is not available on Claude Platform on AWS.

*Do they fall under the standard rate limits?*
No. Fast mode has rate limits of its own, and this holds for every model that offers it. Exceeding one produces a 429 error carrying a `retry-after` header.

*Must access always be requested?*
Not for every model. Some models come with a default fast mode rate limit, and an organization on a qualifying usage tier can use fast mode on them without requesting access.

*Can traffic be split between Claude Opus 5.6 and Claude Opus 5.5 to double fast mode capacity?*
It can't on platforms where both have fast mode, because there the two models share one fast mode rate limit.

*Does heavy standard-speed usage prepare a model for a sudden move to fast mode?*
It does not. A ramp limit caps how fast an organization's token usage on a model can grow, and fast mode usage has ramp limits separate from those for standard-speed usage of that model. Ramp limits can apply to any model, with input tokens and output tokens counted separately, so increase fast mode traffic gradually.

*Where are the limits and the usage against them visible?*
The Rate limits page in the Claude Console shows the limits. The `anthropic-fast-*` response headers let code track usage against them.